# How Claude Code retries a refused request on its own

Some HTTP 400 refusals from the Claude API point at a specific piece of the conversation history. For several of them, Claude Code changes the request and sends it one more time instead of displaying the error. The change depends on what the API refused.

**Redacted thinking.** The message ``Invalid `data` in `redacted_thinking` block`` says that the API couldn't accept a `redacted_thinking` block from an earlier turn. From v2.1.282, Claude Code retries once with the conversation's earlier thinking omitted, and the session continues with no visible error.

**Misplaced system messages.** Part of the reminder and attachment text that Claude Code adds travels as system messages inside the conversation. The API may reject the position of one with `role 'system' must precede an 'assistant' message or end the array`. Claude Code, which recognizes that wording from v2.1.280, resends that text as ordinary user messages in a single retry. Related placement wordings, for example `use the top-level 'system' parameter for the initial system prompt`, trigger the same conversion.

**Hosted web search content.** Three wordings concern search content that the API can't decrypt: ``Invalid `encrypted_content` in `search_result` block``, ``Invalid `encrypted_index` in `text` block`` and `Failed to decrypt web search result content`. Claude Code strips the search calls, results and citations from what it sends and retries once, again without showing the error. Before v2.1.282 it kept those blocks, so later turns and `/compact` all failed. A user on v2.1.281 or earlier runs `claude update` and resumes the session.

**The exception.** ``Invalid `encrypted_stdout` in `encrypted_code_execution_result` block`` has no automatic recovery and still appears to the user. Clearing it takes `/rewind` to a checkpoint before the turn that added the content, or `/clear` for a conversation free of it. Those two commands also handle a web search decryption error that persists.